Priya maintains the infrastructure for a small agency's automation platform. Some of her agents connect to outside tool servers with a fixed token, and she wants to know which server each of those stored logins points at, using the Terraform configuration she already runs.

The Anthropic Terraform provider, which is in public beta, has a data source called `anthropic_beta_vault_credentials` that lists the credentials in one vault. Each entry in `items` carries an `auth` object, and its `static_bearer` part holds exactly one read-only attribute, `mcp_server_url`. That string is the URL of the MCP server that the credential authenticates against, and the schema marks it as Sensitive.

```hcl
data "anthropic_beta_vault_credentials" "team" {
  vault_id = var.vault_id
}
```

Priya supplies the required `vault_id`, then reads `items.auth.static_bearer.mcp_server_url` for each item. The server address is all that `static_bearer` reports.